To handle a failed exchange of an identity provider's JWT for an Anthropic token, code needs the HTTP status and the error details, which `POST /v1/oauth/token` sends in the usual Claude API error shape. The request ID is available too, except in C# and PHP; depending on the SDK, it sits on the error, in the exception's response headers, or in the message. PHP delivers these Workload Identity Federation failures as `OAuthException`, C# as `WorkloadIdentityException`, Java as `UnexpectedStatusCodeException`, Go as an `error`, and Ruby as `Anthropic::Credentials::WorkloadIdentityError`. The name used otherwise is `WorkloadIdentityError`.